An IT manager at a health plan is wary of any tool that rewrites its own rules. Before letting analysts ask Claude for new fraud-screening logic, he wants to know whether suggestions could land in the codebase without anyone looking.

They don't. In the propose-detectors process of the fraud-detection skill in Anthropic's anthropics/healthcare repository, PROPOSE-DETECTORS.md states: "Human reviews and merges. Nothing auto-commits." The step produces proposals of two kinds: deterministic detectors, which are SQL-based `scripts/dNN-*.js` stubs, and adjudicate-time checks, which are markdown text for the `checks/` directory. Claude is told to write them to `$FRAUD_OUT_DIR/proposed-detectors.md` and surface that to the user. From there, a person reviews each proposal and merges the ones worth keeping, so the manager's team decides what enters the skill.